**Who Shortens the History, and When**

Long conversations eventually need shrinking, and on Claude API models with preserved thinking the method decides whether earlier reasoning survives. These models are Claude Fable 5.2, Claude Mythos 5.2, Claude Fable 5.1, Claude Mythos 5.1, Opus 5.5+, Sonnet 5.5+ and Claude Haiku 5.5. Each `thinking` block they emit has a `signature` covering the system prompt, the tools and every preceding message. The API recomputes that record from the request as the client sent it.

Because the comparison uses what the client sent, shortening done by the API is invisible to it. Server-side threshold compaction and context editing belong to Tier 0, the class of non-edits, and need no fix.

Client-side shortening behaves differently. Tail-kept compaction, rolling truncation and background compaction, in which a second request writes the summary while the session carries on and the summary is later swapped in, are Tier 3 causes. The tier number carries a cost meaning. Tiers 0 to 2 (fine, accidental, fixable) are settled by a single fix. Tiers 3 and 4 (recurring, stop) keep costing on every conversation that reaches them, so their drops should be measured before any decision is made.

The `compact-2026-09-04` beta, which provides on-demand compaction, changes this picture: with it, keep-tail and background compaction become append-only. A harness without the beta has no append-only client-side form for them. Simple compaction, performed synchronously, is then the recommended shape. A team that keeps tail-kept or background compaction anyway can send `drop_block` from the swap onward or strip the thinking out of the turns it keeps. Dropping has its own price: dropped blocks are not billed, but the model re-creates the reasoning it can no longer read, which can raise output tokens.